After an automation key turns up in a public paste, a car-wash chain's developer reviews its two connections to Claude and notices they look different. One page shows a **Beta token**. The other, for loyalty-program MCP servers, carries the banner "This is a beta tunnel."

Both are research preview MCP tunnels in Claude Enterprise, and the key is a Tunnels API key. An Owner revokes each active key and rotates the Beta token. The tunnel with the banner follows the beta tunnel steps:

1. Revoke the keys with **Manage keys** under **Tunnels API**.
2. Remove each custom connector pointing at the tunnel domain in **Organization settings > Connectors**.
3. Archive the tunnel. Archiving is permanent.
4. Contact the Anthropic account team.

The response ends with a check of each tunnel. For a tunnel on a release before 3.0.0, ask the account team for that check and revoke no certificate until then.